"Misgrounded citation" is the name that the `brief-section-drafter` skill, in the litigation-legal plugin of Anthropic's claude-for-legal repository, gives to a particular failure mode: the cite exists and the passage exists, but the passage doesn't support the proposition as stated. The skill says a cite that supports only part of a claim is how a tribunal catches a lawyer stretching, and calls it the single most common way a lawyer's credibility erodes in front of a court.